An engineer maintains a small gateway that relays Claude's streamed answers to in-store kiosks. Its event handler has a case for each name she has seen, including `message_start`, `content_block_start`, `content_block_delta`, `content_block_stop`, `message_delta`, `message_stop`, `ping` and `error`. The default case aborts the connection, on the theory that an unfamiliar name means corrupt data.

The theory is wrong for the Claude Messages API. Under the Claude API versioning policy, new streaming event types may be added, and code that consumes a stream should handle unknown event types gracefully. An unrecognized name can simply be a newer kind of server-sent event.

With the current design, such an addition would cut off a shopper's answer. She can change the default case to log the unfamiliar event's `type` and continue reading, so the kiosk still receives the events that the gateway does understand.